**Is there some way to let Claude work with my Zoho Mail inbox? I'd like to just ask for things in plain English instead of clicking around.**

Yes. The Claude marketplace on claude.com lists a Zoho Mail entry with an "Add to Claude" option. The product is called the Zoho Mail MCP Server, and it is also described as the Zoho Mail MCP connector. According to the listing, it lets AI assistants access and manage emails using natural language, and it enables them to interact with email and mailbox data in the same way. That matches what you describe: you phrase the request in ordinary words, and the assistant works with your mailbox data through the Zoho Mail connector.